`settingSources` (TypeScript) and `setting_sources` (Python) are the Claude Agent SDK options that list which settings sources an agent loads. By default an agent loads user, project and local settings files, so naming only some of them keeps the rest out. This TypeScript example loads the project's shared settings and skips user and local settings:

```typescript
const options = {
  settingSources: ["project" as const],
};
```

The Python form is `setting_sources=["project"]`.